An invoice-matching run gave wrong totals, and the agent says it no longer has the plan it used. Telling it to match the invoices again will not bring that plan back. Claude Managed Agents (beta) agents write a fresh plan for a fresh run, so the repeat would reveal nothing reliable about the faulty one. The better course is to say that the original is unavailable and examine the first run's events and threads. The per-run plan at issue is called the dynamic workflow.